**Q: Zoom Apps guest mode: what are the auth states, and in what order?**

There are three, according to the Guest Mode example in the Zoom plugin of Anthropic's knowledge-work-plugins repository. They progress from Unauthenticated to Authenticated to Authorized.

1. **Unauthenticated:** the participant is an external guest with no Zoom identity, and the app shows a limited UI.
2. **Authenticated:** the participant has a Zoom identity but is a Zoom user without the app. This user can be sent through `promptAuthorize`, the Zoom Apps SDK call that asks for authorization.
3. **Authorized:** the participant has OAuth tokens and full app access, with all APIs available.